**The Harbor Bridge response in Anthropic's quoting example**

The Harbor Bridge response is the model answer inside Anthropic's system prompt example for teaching Claude Fable 5.1 to mark quotations. It begins with two tool lines:

```text
[web_search: Harbor Bridge closure Riverton Ledger]
[web_search: Harbor Bridge closure Coast Dispatch]
```

It then compares the two newspapers' coverage in indirect speech and quotes a single short phrase, "entirely foreseeable." Substitute your own tool's name in both lines so that the model reads them as templated tool output rather than literal text to emit.